# Worked example: testing candidate names for a Claude Code plugin

Before settling on the `name` value in a Claude Code plugin's manifest, `plugin.json`, an author can test candidates against the validation regex published in the plugin-dev plugin's manifest reference:

```javascript
/^[a-z][a-z0-9]*(-[a-z0-9]+)*$/
```

In words, the reference requires a name made only of lowercase letters, numbers and hyphens, with no spaces or special characters, that starts with a letter and ends with a letter or number.

| Candidate | Result | Reason |
|---|---|---|
| `api-tester` | Valid | Lowercase words joined by a hyphen |
| `code-review` | Valid | Meets every character rule |
| `git-workflow-automation` | Valid | Several hyphenated parts are allowed |
| `API Tester` | Invalid | Uppercase letters and a space |
| `code_review` | Invalid | An underscore is not an allowed character |
| `-git-workflow` | Invalid | Does not start with a letter |
| `test-` | Invalid | Ends with a hyphen |

One requirement lies outside the pattern: the name must also be unique across all installed plugins.

Suppose the author picks `api-tester`. That choice affects the `keywords` field, an array of strings used for plugin discovery and categorization, because the reference advises against duplicating the plugin name there. It recommends 5-10 keywords that include functionality categories, technology names and common search terms. Drawing on the categories it lists (functionality, technologies, workflows and domains), the author might write:

```json
{
  "name": "api-tester",
  "keywords": ["testing", "debugging", "typescript", "ci-cd", "devops"]
}
```